`onQueued` and `onProcessed` are application-written callbacks in this TypeScript pattern for tracking the delivery state of events sent to a Claude Managed Agents session. The stream loop picks one by checking `processed_at`, which is `null` while an event is queued and a timestamp once it is processed:

```ts
for await (const event of stream) {
  if (event.type === 'user.message') {
    if (event.processed_at == null) onQueued(event.id)
    else onProcessed(event.id, event.processed_at)
  }
}
```

The `event.id` passed to each callback is assigned by the server. Linking it to an optimistic message (one rendered locally at send time) is the application's job, typically done with the return value of `events.send()` or by FIFO ordering.